Tool search, programmatic tool calling and compaction are three Claude Platform capabilities that Anthropic groups together in the Code with Claude session "Getting more out of the Claude Platform". The session's description presents all three as serving one purpose, which is to keep context lean for long-running agents. They correspond to the "manage context" part of the session's opening line, "Cut cost, manage context, boost intelligence."